**Q: With ordinary APIs I send the request and then read the response. Can I structure a Claude Managed Agents turn in PHP the same way: send first, listen second?**

Reverse those two steps. The session's server-sent events (SSE) stream delivers only what happens after it opens, so a message sent first can produce events you never see. A turn in the PHP SDK has four steps: open, send, loop, close.

```php
$streamingClient = new GuzzleHttp\Client(['stream' => true]);

// 1. Open
$stream = $client->beta->sessions->events->streamStream(
    $session->id,
    requestOptions: ['transporter' => $streamingClient],
);
// 2. Send
$client->beta->sessions->events->send(
    $session->id,
    events: [
        [
            'type' => 'user.message',
            'content' => [['type' => 'text', 'text' => 'List the failing tests']],
        ],
    ],
);
// 3. Loop
foreach ($stream as $event) {
    // handle events, answer paused calls, break when the turn ends
}
// 4. Close
$stream->close();
```